An IAM identity can hold the `redshift-data:*` permission for the Redshift Data API and still lack the separate permission to retrieve database credentials, such as `redshift-serverless:GetCredentials` for a Serverless workgroup or `secretsmanager:GetSecretValue` for a Secrets Manager secret. Anthropic's claude-tag-plugins redshift-api reference describes this gap as the usual, though not the only possible, explanation for one error: a `ValidationException` whose message concerns credentials.